For information security, the `compliance-tracking` skill in Anthropic's Operations plugin points to a framework whose key requirements it gives as risk assessment, security controls and continuous improvement. The framework described this way is ISO 27001. The skill, kept in the anthropics/knowledge-work-plugins repository, lists it alongside SOC 2, GDPR, HIPAA and PCI DSS.